**Change ticket: admit a new training center to the Claude Enterprise IP allowlist**

**Reason.** The organization's IP allowlist is on, so requests from the new site's address are blocked until its range is added. The network team will make the addition through the Claude Admin API's beta IP allowlist endpoints, which it can also use to remove unused ranges and to read the list for audits.

**Access.** The team's reporting tool holds an Enterprise Admin API key with `read:ip_allowlist`, which can read the list but not change it. A key with `read:org_audit` would not help, since that scope reads the list and other organization data. This change needs `write:ip_allowlist`, the scope that allows both reading and replacing.

**Steps.**

1. Read the current ranges and `ip_ranges_version` with `GET /v1/organizations/ip_allowlist`.
2. Send `POST /v1/organizations/ip_allowlist` with the complete new list (all current ranges plus the site's range) and the version from step 1.
3. Wait for the change to apply, and watch applications for 403 responses.

**Not part of this ticket.** No range that is in use is being replaced. That case has its own procedure for moving traffic to a new range and would need a different plan.

**Reviewer question: can the script turn the allowlist off if something goes wrong?** It can't. The API reads and replaces the same list that the claude.ai settings page shows, but switching the allowlist on or off is done in settings by someone who manages it, such as an admin or owner. Any fallback that depends on disabling the allowlist needs one of those people available.